**Already uploaded my files with the Files API. How do I reference one and get citations? Different syntax for PDF versus text?**

The syntax is the same for both. In the Claude Messages API, give the `document` block a `file` source and enable citations. The `file_id` value is the `id` that the Files API returned when you uploaded the file. With the Python SDK, where `file_id` holds that value:

```python
client = anthropic.Anthropic()

cited_response = client.messages.create(
    model="claude-opus-5-6",
    max_tokens=1024,
    messages=[
        {
            "role": "user",
            "content": [
                {
                    "type": "document",
                    "source": {"type": "file", "file_id": file_id},
                    "citations": {"enabled": True},
                },
                {"type": "text", "text": "Summarize this document."},
            ],
        }
    ],
)
```

The citations reflect the document type: plain text files are cited by character indices and PDFs by page numbers.